Citations tagged `verify` carry higher fabrication risk and should be checked first, using a legal research tool such as Westlaw or CourtListener. That advice appears in a citation check stating that the FTC rules, NAD decisions, state UDAP statutes, sector regulations and platform policies cited in a review are AI-generated and unverified. The check closes the review template of marketing-claims-review, a skill in the product-legal plugin of Anthropic's claude-for-legal repository. Just before it sits the "Substantiation needed before ship" table, which assigns each claim's missing data to the product manager, data team or engineering.